A research tool feeds long academic papers to Claude and records prompts and responses in its traces. The developer wants control over how much text each trace record carries and is about to write a trimming function.

The Anthropic SDK's OpenTelemetry support already has a setting for this. Every span, the SDK's trace record of an operation, has a content limit, which defaults to 0.75 MB. The option `traces.max_content_bytes` changes it. In the Python SDK, `max_content_bytes` is nested under `traces` inside `open_telemetry`; the environment variable `ANTHROPIC_OPEN_TELEMETRY_TRACES_MAX_CONTENT_BYTES` changes the same limit. When the client is given `open_telemetry`, the variable is overridden, so the limit then belongs in code.

The name is `traces.maxContentBytes` in TypeScript, Java and PHP, `Traces.MaxContentBytes` in C#, `option.WithOpenTelemetryTracesMaxContentBytes()` in Go and `Traces::max_content_bytes()` in Rust.